A team choosing where to store Terraform state for the Anthropic Terraform provider needs remote storage with encryption, versioning, access logging, access control and locking, open for reading to the applying pipeline alone. Several setups can be configured that way. With S3, add a KMS key and least-privilege IAM. With GCS, use a customer-managed key. A third option is HCP Terraform. Each of the three is an example of a remote backend.